**How to review a skill before it ships, using the single agent loop kit's template**

Anthropic's single agent loop kit helps teams turn subagents into skills and tools for one main agent, a step it calls the fold. A reviewer can check a new skill against the kit's template, `skill/templates/skill-template.md`, in this order.

1. **Read the frontmatter.** Confirm that `name` is short and kebab-case. Check that `description` is one or two sentences, tells what the skill covers and when to load it, and is phrased as a user would phrase it. Compare it with the other skills' descriptions, because the template says it "Must not sound like any other skill."
2. **Go through "Rules and why".** Every rule should come with its reason. For any hard limit, verify that the tools enforce it. The skill lists such limits so that the agent can tell a user why something turned out as it did.
3. **Find the owner.** The template closes with an HTML comment headed "Before this ships", and its first item asks for an owner who is a named person.
4. **Find the eval.** The checklist asks for the path of the eval that covers the skill.
5. **Check the with and without test.** Two scores should be recorded, one with the skill and one without it. Matching scores mean that the skill is deleted.
6. **Trace the origin.** The last item records the subagent or prompt the skill came from, given as its path at the commit before the fold.

The kit is published as a reference implementation. It is not maintained and is not accepting contributions.